Kenji builds internal tools for a restaurant group and has put several services behind one endpoint. He wants the model to find out, while it works, which of them it is allowed to call.

The Claude Tag custom gateway sample (anthropics/claude-tag-wif-gateway-sample) serves a discovery route for this:

```
GET /list-services
```

It returns the services that the calling agent's principal may use, where the principal is the identity the gateway's config maps that agent to. The sample's README reasons that a gateway is most useful when the model can learn what it wraps and how to use it. For the agent to read the route at runtime, Kenji names both the gateway and the route in the custom instructions of the scope whose bundle holds the gateway. The README calls this one useful pattern and says an OpenAPI spec is an equally valid shape.